The `org:admin` scope on an access token is what the Claude Admin API expects for sensitive actions in a Claude Console organization. These are the requests that alter who has access, weaken the organization's protections, or move its data, such as `POST /v1/organizations/invites`. Out of the box, every type of API key is barred from them. Because the token is short-lived, a leak does less harm. One request, the user profile `data_controls` call, takes a token with the `user:developer` or `workspace:developer` scope instead.